In Claude Code's auto mode or plan mode, and when the session connects directly to the Anthropic API, shell commands that would normally bring up a prompt under the outside-read block can go to the auto mode classifier for review. The block in question is `permissions.blockReadsOutsideWorkingDirectories`, the setting from v2.1.257 onward that keeps Claude's file tools from reading beyond the working directories.